`block.thinking` is the text of a `thinking` block in a Claude Messages API response. When Claude Sonnet 5.5 is asked for extended thinking with `"display": "summarized"`, that text is a summary of the reasoning. The Claude Cookbook measures it in Python by applying `len()` to each thinking block and summing the results. The number obtained is a count of characters, not tokens. Here `response` is the result of `client.messages.create`.

```python
summary_chars = sum(
    len(block.thinking) for block in response.content if block.type == "thinking"
)
```